Tracing a Claude Enterprise member's effective spend limit (the limit that actually applies to them) back to the configured row behind it takes one read. The member's effective row includes a `spend_limit_id`, and the Spend Limits API returns the single configured limit with that ID from `GET /v1/organizations/spend_limits/{spend_limit_id}`. Python code makes the same request with the beta method `client.beta.organization.spend_limits.retrieve("spl_01AbCdEfGhIjKlMnOpQrSt")`. An Enterprise Admin API key with `read:spend_limits` is required, and Claude Console organizations have no access to the endpoint.